Check the body size limit, the rewrite rules and the retry policy before exposing self-hosted Claude Managed Agents beyond its Kubernetes cluster. The limit has to allow 32 MiB, and uploads need more than that if you use the Files API. Nothing may modify a request's path or headers on the way through. Retries must not repeat a `POST` once a server has accepted it. All three requirements fall on the load balancer or ingress that terminates TLS ahead of the `cma-server` Service.